"Scaling agentic coding across your organization," a guide from Anthropic, lists tasks for the pilot developers who try Claude Code first in a rollout. One of these tasks is to spend time using Claude Code for common use cases. The guide describes this hands-on use as the best way to realize which customizations are useful and to make sure the tool works well with the organization's codebase.